# Exercises: EFS events and features

Each problem concerns a platform that offers Enterprise Frontier Safeguards (EFS) to its customers on Claude Platform and subscribes to the `user_profile.program_status_updated` webhook event.

**1.** Which of these can trigger the event? (a) Anthropic withdraws a customer's approval. (b) The platform marks a customer, whose status becomes `pending`. (c) The platform ends EFS for a customer. (d) A user profile is deleted.

*Answer:* (a) and (c). Approval and a feature becoming `inactive` are further examples of triggers. Cases (b) and (d) send nothing and need a scheduled check, as does the decline of a user profile without EFS approval.

**2.** An event arrives. Which of its fields gives the new status?

*Answer:* None does. The event supplies `data.user_profile_id`. Retrieve that profile with `GET /v1/user_profiles/{id}` and read `programs.efs`.

**3.** The retrieved `programs.efs` matches the stored copy exactly. Is something broken?

*Answer:* Not necessarily. The event means the status might have changed, and one can come with no visible difference.

**4.** A different retrieval returns the object below. What does the approval cover?

```json
{
  "status": "active",
  "features": {
    "data_retention_exemption": { "status": "active" },
    "cmek": { "status": "inactive" },
    "storage": { "status": "active" },
    "human_review_exemption": { "status": "active" }
  }
}
```

*Answer:* Three features are active. The customer's traffic can use models that normally require data retention, a bucket that the platform or the customer holds, and a workspace with Anthropic Human Review turned off. The inactive one, `cmek`, is the feature for an encryption key held by the platform or the customer.